Continuation is the fallback credit option (Claude Messages API, beta `fallback-credit-2026-07-01`) that lets a fallback model resume a refused answer. It applies when `fallback_has_prefill_claim` in the refusal's `stop_details` is `true`. Append the refused `content` to the end of `messages` as one assistant message and send the token with the retry. Remove tool calls that have no result first, and trim trailing whitespace after that. The fallback model proceeds from the partial text, and server tools that already ran aren't run again.